**Same tool name, new schema, untouched `tools[]`**

An agent's `get_weather` tool needs a `unit` field while a Claude API conversation is running. The original `tools[]` array can stay as is: append a `system` message whose `tool_addition` holds the full replacement, which governs the rest of the conversation. This `tool_definition` form needs beta header `inline-tools-2026-09-15`. While the beta lasts, computer use and browser use tools can't take this route and must be listed in `tools`, then added by reference.

```python
{"role": "system", "content": [
    {"type": "tool_addition", "tool": {"type": "tool_definition", "definition": {
        "name": "get_weather", "description": "Get weather",
        "input_schema": {"type": "object", "properties": {
            "city": {"type": "string"},
            "unit": {"type": "string", "enum": ["celsius", "fahrenheit"]}}},
    }}},
]}
```